At a chain of fitness clubs, the head-office desktop app is written in C#. Its maintainer is adding a grid of everyone in the chain's Anthropic organization and wants it filled completely, without a "load more" button or any bookkeeping about which batch comes next.

The Admin API on Claude Platform supplies the member list. It manages the organization and is available in C# SDK releases from August 26, 2026 on. The request is `client.Beta.Organization.Users.List(new() { Limit = 10 })`. Given the page that comes back, held in a variable named `page`, the `Paginate()` method moves through the results and fetches further pages automatically:

```csharp
await foreach (var u in page.Paginate())
{
    // add u to the grid
}
```

C# capitalizes each accessor and the `Limit` property. The default client reads an Admin API key (`sk-ant-admin...`) from `ANTHROPIC_API_KEY`.